Spreading 120 file-sourced documents over four seed messages, 30 in each, does not get them into a new Claude Managed Agents session. The limit of 100 file-sourced `document` content blocks applies to the combined list, so the create request returns 400. Oversized payloads meet a different code: past 32 MB of request body, the answer is 413. Both rejections concern session create requests that use `initial_events` to send events at creation.